Usage counted inside a Zoom Video SDK client app can be passed to your own backend at intervals. In the Zoom plugin's minutes-calculation guide, the JavaScript tracker takes the object returned by `calculateUsage()` (session duration, total participant-minutes and participant count), serializes it with `JSON.stringify`, and sends it in a POST request to the path `/api/usage`. That job falls to `reportUsage()` on the `UsageTracker` class, which carries the comment "Send to your backend periodically".

```javascript
await fetch('/api/usage', {
  method: 'POST',
  headers: { 'Content-Type': 'application/json' },
  body: JSON.stringify(usage)
});
```